A surf-forecast app's developer sees a lopsided pattern. Her Claude Haiku 4.5 agent rarely asks the stronger model for input, which looks sensible when it fetches buoy facts and costly when it rewrites the tide-chart renderer without a plan.

The setup is the advisor tool, in beta on the Claude API with the header `advisor-tool-2026-03-01`. It lets an executor model (here Haiku) consult an advisor model partway through a task. Claude Haiku 4.5 applies the tool's default guidance conservatively. On research and lookup, that yields an appropriately low call rate. On coding, it gives up quality, because an early consult there is reliably worth its cost.

Anthropic published an alternative Haiku system prompt to close that coding gap. She should adopt it, in place of the standard timing and advice blocks, only for an executor whose work is predominantly coding or write tasks, and leave the lookup-heavy agent off it.